**Preserved thinking: readable and unchanged**

Preserved thinking is the Claude Platform rule for reusing thinking blocks, where Claude works through a problem, from earlier turns. A block is used only when the current model can read it and everything ahead of it is unchanged. That preceding content includes the system prompt, the tools and the earlier messages, so modifying any of them means Claude stops using the block.